**How to get from a line item to its hours in quote-build**

These are the steps that the quote-build skill, part of Anthropic's Claude for Manufacturing plugin, sets for Claude.

1. **Check the geometry estimate, if there is one.** An `approval.status` of `confirmed` means the estimator passed Gate 3, the sign-off on that model, tolerance reading and operation list. A `draft` estimate is unconfirmed, and its hours stay out of the quote unless the estimator says otherwise in the run; the internal sheet then records who said so and that the model was unconfirmed. If `drawing_revision_priced_to` differs from the intake line's `revision`, the estimate is for another part and blocks.

2. **Get Gate 3 for a line without an estimate.** In Chain 1 such a line needs the gate too. Where `rfq-to-quote` is running or an intake form was loaded, and no Gate 3 entry names the line at this revision, show its operation list and tolerance reading and stop, computing no hours or price for it that turn. Approval of the bid does not count. Record the yes in `gates_passed`, under the routing's revision if the line has none. A price counter on a released quote does not ask again.

3. **Flag capability before pricing.** Carry the form's `constraint_violations`, and flag any tolerance tighter than the plant has demonstrated on that process by name, value and capability, on the internal sheet and as a plain statement of what is quoted in the assumptions.

4. **Read `reference/hours-ladder.md`, then take the best rung per operation:** a cited routing for this part and revision; closed-job actuals not flagged `probable_standard`; geometry-derived hours from the confirmed estimate (the CAM path where Fusion and plant cutting data exist, the feature path always); then first principles, naming what would firm them up. Another revision's routing is shown as superseded and never priced from.